The Claude Partner Network is the group whose members have access to Anthropic's role-based Claude certifications, and firms can apply to join it. Members can earn four certifications, named Claude Certified Associate: Foundations, Claude Certified Developer: Foundations, Claude Certified Architect: Foundations, and Claude Certified Architect: Professional. Courses that prepare candidates for certification are in the Anthropic Partner Academy.